**Staging files for a session**

Staging files for a session is how a Claude Managed Agents (beta) session on a self-hosted environment gets its own input files. A self-hosted environment runs the agent's tools on infrastructure you control, and it supports only `memory_store` resources. Attaching inputs as a `file` resource is not available there, because the API rejects such a session with a 400 error. Staging takes the place of that attachment.